# Post-migration review: a ticket router on Claude Haiku 5.5

**Background.** Consider a support team that sorts incoming tickets into queues through the Claude API. Routing is the kind of high-volume, latency-sensitive job that Claude Haiku 5.5 is built for, along with classification, extraction and subagent tasks. The team switched models from Claude Haiku 4.5 and left the request builder alone. Three problems followed.

**Problem 1: prefill.** The builder closed `messages` with a partial assistant turn, `Queue:`, for the model to continue. That technique is called assistant message prefill, and Claude Haiku 5.5 answers it with an error. The fix was to delete the partial turn so that `messages` ends with a user turn.

**Problem 2: sampling settings.** A shared configuration added `temperature` to every call. Sampling parameters can return an error on Claude Haiku 5.5, so the team removed `temperature` and confirmed that `top_p` and `top_k` were absent too. Both this and the prefill error are breaking changes from Claude Haiku 4.5.

**Problem 3: declined requests.** A few tickets received no queue. Safety classifiers can decline a request on Claude Haiku 5.5, and such a response carries `stop_reason: "refusal"`. Server-side fallback isn't available, so the client has to handle the case. The router now checks for that stop reason and sends those tickets to manual triage. The team also deleted a prompt line telling the model to write out its reasoning, because instructions of that kind should be removed for Claude Haiku 5.5.

**Follow-up.** The model supports adaptive thinking with the `effort` parameter, which the team plans to tune next.